**Q: I got an email inviting me to a Claude artifact from someone I've never heard of. Can I stop this without them finding out?**

Yes, report the invitation. The sender isn't notified. First sign in to Claude with the email address that the invitation was sent to. Then either click "Report this invitation" in the email or, on the invitation page, click "Didn't expect this? Report this invitation."

Reporting from the invited address does two things: it declines the invitation, and it blocks further invitations from that person. The address matters, because a report made while signed in with a different address doesn't decline the invitation.